# Troubleshooting: `mcp-publisher login http` fails although the file loads for you

**Applies to:** HTTP authentication with the official MCP (Model Context Protocol) Registry, currently in preview.

**Symptom:** You can retrieve `/.well-known/mcp-registry-auth` with a browser or `curl`, yet the login is rejected. Read the detailed error, because a fetch failure and a signature mismatch have separate causes.

**Cause 1: the Registry cannot use the endpoint.** Your own request proves only that your machine has access. The Registry performs a separate fetch from its infrastructure on Google Cloud. When that fetch fails, you see `token exchange failed with status 401` along with details such as `dial tcp <ip>:443: i/o timeout` or `HTTP 301: failed to fetch key from ...`. Before another login, check the endpoint against each requirement:

- Request: an HTTPS `GET` carrying `Accept: text/plain` and `User-Agent: mcp-registry/1.0`.
- Timeout: the full request finishes within 10 seconds.
- Size: the body is the proof record and does not exceed 4096 bytes.
- Redirects: none are followed, so any `3xx` status fails and `200 OK` is required.
- Network: the address is public, and no bot-management rule, geo-block or allowlist shuts out Google Cloud ranges.

**Cause 2: the signature and the record use different algorithms.** The proof record is the line `v=MCPv1; k=...; p=...`, with the algorithm in `k=` and the public key in `p=`. If it declares `ecdsap384` while the CLI signs the timestamp with Ed25519, verification fails even though the file was delivered correctly. The opposite pairing, an `ecdsap384` signature with an `ed25519` record, fails as well. Compare the served `k=` and `p=` values with the `Expected proof record:` line that the login command prints.